**`content[0]` isn't the tool call. What did I miss?**

*My parser takes the first item of `content` from a Claude Messages API response and expects a tool name. With `claude-opus-5-6` it found something else there.*

Claude can think before it calls a tool, and the thinking takes a block of its own. In an example with `claude-opus-5-6`, the model thinks, calls the tool and stops, so a `thinking` block comes first and the `tool_use` block second:

```json
"content": [
  { "type": "thinking", "thinking": "", "signature": "EosnCkYICxIMMb3L" },
  {
    "type": "tool_use",
    "id": "toolu_01T1x1fJ34qAmk2tNTrN7Up6",
    "name": "get_weather",
    "input": { "city": "San Francisco" }
  }
],
"stop_reason": "tool_use"
```

The `stop_reason` of `"tool_use"` tells you a call is waiting. Find the call by its `type`, and keep the thinking block, because it is required in your next request.